# Worked example: fixing a test from the train

Priya maintains a web service whose repository is on GitHub. On her commute she hears that a date-parsing test is failing. She wants the fix to keep progressing after the phone goes back in her bag, so she uses a Claude Code cloud session, which runs on cloud infrastructure that is Anthropic-managed by default. A GitHub repository and a task that should run unattended are the two conditions that point to this kind of session.

**Starting the session.** Her GitHub account is already connected, which starting a cloud session this way requires. In the Claude app, available for iOS and Android, she opens the Code tab, selects the repository and the branch, describes the task and submits it:

```text
The date-parsing test is failing on this branch. Find the cause and fix it.
```

**Checking in.** A few stops later she opens the session again. From that view she can read the progress so far, reply to questions from Claude, or send the work in a new direction. Claude has asked which of two date formats the service should accept, and she answers. She then redirects it to leave the test file alone and change only the parser.

**Following up.** Once a pull request exists for the change, she gives one more instruction:

```text
Watch this pull request and fix CI failures or review comments as they arrive.
```

She puts the phone away, and the cloud session continues without it.